A computer science student dumping frames from a Zoom Video SDK session on Linux notices that each picture arrives in three pieces, and that two of them hold far less data than the first. She wonders whether her capture is dropping bytes.

The uneven sizes are part of the format. Raw video in the Zoom Video SDK is YUV420 (I420), which stores a frame as three separate planes. As the Zoom plugin's Linux Video SDK guide lays it out, the Y plane carries luminance, or brightness, at full resolution. The U plane and the V plane carry chrominance, the color information, and each has 1/4 resolution.

She should therefore read the Y plane as the full-size one and treat U and V as quarter-resolution planes whose values are shared among neighboring pixels.